The irreversible step in setting up a Google Cloud KMS key for Claude is adding the key on Claude Enterprise and attaching it to a workspace on Claude Platform. Each of those steps asks for an acknowledgment. A Claude Platform admin gives it between clicking **Save** and clicking **Confirm**, while a Claude Enterprise Owner or Primary Owner gives it ahead of **Continue**. The acknowledgment is a checkbox confirming that you have read the documentation on customer-managed encryption keys (CMEK).